SEP-1319, the Model Context Protocol (MCP) proposal created on 2025-08-08 to decouple request payloads from RPC method definitions, has Final status. Its text is therefore preserved as a historical record of the design as it was accepted. Protocol changes made after finalization do not appear in it. For authoritative requirements, readers turn to the current MCP specification and that specification's changelog.